**Linking commits back to the Slack conversation**

The mobile team at a retail company asks Claude for changes in Slack, and their release manager, Aiko, pastes thread links into commit notes by hand. She'd like a git hook to do it.

Their Claude Tag sessions run in a Claude Code self-hosted environment (public beta on Team and Enterprise plans), where the `CLAUDE_CODE_REMOTE_SLACK_*` variables describe the conversation: `CLAUDE_CODE_REMOTE_SLACK_THREAD_URL`, `CLAUDE_CODE_REMOTE_SLACK_THREAD_TS`, and `CLAUDE_CODE_REMOTE_SLACK_CHANNEL_ID`. They are readable in the wrapper script that the runner starts in place of Claude Code, in the `command` lifecycle hook, and in whatever the session runs, including shell commands, git hooks, and Claude Code hooks. Aiko's git hook therefore qualifies.

The `spawn-runner` hook is the exception: it doesn't receive these variables. Each one can also be unset, even in a Claude Tag session, so her hook reads the link as `"${CLAUDE_CODE_REMOTE_SLACK_THREAD_URL:-}"`.